**`session_id` in Claude Code status line input**

`session_id` is a field in the JSON session data that Claude Code sends on stdin to a status line script, the command whose output appears in the bar at the bottom of the interface. Its value is stable for the lifetime of a session and unique per session. Those two properties make it the right value for naming a cache file. A Python script reads it like this:

```python
data = json.load(sys.stdin)
session_id = data['session_id']
```